**No exception does not mean a good tool input**

A streamed turn can finish without errors and still deliver a tool input that is missing data. Malformed JSON may be silently truncated by the Python SDK's tolerant parser, and nothing on the Claude API server caught it earlier. Validating the parsed input against the expected shape, before execution, is therefore the application's job. The tool setting that creates this responsibility is `eager_input_streaming`.

```python
def check_required(tool_input, schema):
    missing = [k for k in schema["required"] if k not in tool_input]
    if missing:
        raise RuntimeError(f"missing fields: {missing}")
```